Uber's AI Detection and Response (ADR), an open-sourced product for real-time telemetry and action in agent harnesses, complements Anthropic's safeguards, according to Uber's Chief Information Security Officer, Philip Martin. In an October 13, 2026 interview with Anthropic, he said Uber has its own view of what is going on plus output from Anthropic's classifier. Uber can integrate both into its overall detection environment, much like a traditional cybersecurity one, to detect when an agent is acting outside its bounds and respond in real time.